A warehouse-operations copilot on Claude Opus 5.5 has three code paths that alter history already sent to the Claude API: a growing tool list, trimmed tool results and a re-rendered system prompt. The engineer has bundled all three repairs into one large pull request.

Split it into three. These paths break preserved thinking, the check that ties each `thinking` block to the system prompt, tools and messages before it, and a migration fixes one cause per diff. There are two reasons. A revert stays clean: if the tool-result repair has to be backed out, the other two remain in place. The effect also attributes: when an edit vanishes from the `prefix_diff.py` output, which lists each history edit on its own line, or a quality score shifts, the engineer knows which repair produced it.